The text editor tool, Anthropic's tool for letting Claude view, create and edit text files, is supported by these models: claude-fable-5-2, claude-mythos-5-2, claude-fable-5-1, claude-mythos-5-1, claude-fable-5, claude-mythos-5, claude-mythos-preview, claude-opus-5-6, claude-opus-5-5, claude-opus-5, claude-sonnet-5-6, claude-sonnet-5-5, claude-sonnet-5, claude-haiku-5-5, claude-haiku-4-5-20251001, claude-opus-4-8, claude-opus-4-7, claude-opus-4-6, claude-sonnet-4-6 and claude-opus-4-5-20251101.